**If my onboarding job runs twice, does a second invite to the same email just replace the first?**

No, the second call fails. In a Claude Enterprise organization, the Admin API's `POST /v1/organizations/invites` answers with a 400 when that email address already has a pending invite. You get a 400 too when the address belongs to someone who is already a member.

In both cases the error names the existing resource, so you can tell whether you collided with an outstanding invite or with a current member. Have your job check for that when it sees a 400, because this endpoint also returns 400 for other reasons, such as having no free seat on a plan with a finite seat pool.